**Q: Do I have to switch something on before our people can make their own skills in Claude Desktop? And if we decide we don't want that, can I stop it? We're a Claude for Government customer.**

You don't need to switch this setting on, and you can stop it. Claude for Government release 2026.09.15.1 added the "Let members create skills" setting under Config > Integrations, and it is on by default. Turning it off stops members from creating or uploading skills of their own in Claude Desktop. It covers both routes, creating and uploading. Note that its default is the opposite of the settings for members' own connectors, plugins, and plugin marketplaces under Config > Integrations, which are off by default.